**I set `defaultModelEffort`, yet one developer's Code sessions start at another level. Isn't the admin key supposed to win?**

Not in Code. In Claude Desktop on third-party (3P), `defaultModelEffort` sets the effort level that the default model starts at, but two Claude Code settings take priority over it in Code: the `CLAUDE_CODE_EFFORT_LEVEL` environment variable and `effortLevel` in Claude Code's settings. Check whether that developer has either one set.

If what you need is an upper limit and not a starting point, set `maxEffort` on the model's `inferenceModels` entry. In Code sessions, that cap also limits Claude Code's own effort settings, such as `CLAUDE_CODE_EFFORT_LEVEL` or the `/effort` command.